"What share of this run was reasoning?" asked the lead of a team whose agent drafts museum audio-tour scripts. The agent's long history gets condensed along the way, it sometimes consults an advisor, and a request occasionally falls back after a first attempt. The developer wanted one reasoning figure that covered all of it.

The Claude API doesn't report such a figure. With thinking, `usage.output_tokens` and `usage.output_tokens_details.thinking_tokens` both omit three kinds of model call: compaction summaries, advisor calls, and attempts made before a server-side fallback. Each of those appears as an entry in `usage.iterations`, and the entries have no thinking count of their own.

An accurate report has two parts. It shows the thinking share from `thinking_tokens`, labeled as excluding those calls, and it lists the `usage.iterations` entries separately with no split between thinking and other tokens.